**Making plugin features available to a Python agent**

A Python application that wants the commands, agents and other features of Claude Code plugins in its session describes each plugin folder as a dictionary. One folder can use a relative path while another uses an absolute one. With the Python Claude Agent SDK, that list becomes the `plugins` argument of `ClaudeAgentOptions`, which `query()` receives as `options` inside an `async for` loop.

```python
import asyncio
from claude_agent_sdk import query, ClaudeAgentOptions


async def main():
    options = ClaudeAgentOptions(
        plugins=[
            {"type": "local", "path": "./my-plugin"},
            {"type": "local", "path": "/absolute/path/to/another-plugin"},
        ]
    )
    async for message in query(prompt="Hello", options=options):
        pass


asyncio.run(main())
```